**`status` pairing between Security posture results and activities**

The `status` field appears in both the Compliance API's Security posture endpoint response and the Activity Feed's attestation activities, with different values. While the attestation is in effect, they pair as follows:

| Response `status` | Activity `status` |
| --- | --- |
| `attested_completed` | `completed` |
| `attested_accepted_risk` | `accepted_risk` |
| `failed_check_accepted_risk` | `accepted_risk` |

The activity value `control_failed` has no partner among the response values.